**Troubleshooting: planning gaps in a Claude customer support chatbot**

*The chatbot cannot answer product questions, such as what electric vehicle coverage includes.*

Check what Claude has been given. Providing product information requires that the necessary material be in Claude's context. This might mean you need a RAG (retrieval-augmented generation) integration, which retrieves relevant material and supplies it to the model. Quickly retrieving, processing, and combining information from vast knowledge bases is one of the reasons to use Claude for support, since a human agent might need time to consult multiple sources, but the product facts still have to reach the context.

*Test cases miss whole categories of conversation.*

The interaction was probably treated as one job. Support chat bundles question answering, information retrieval, and taking action on requests into a single exchange. Break your ideal interaction into every task Claude should perform so that each one can be prompted and evaluated, and so that the full range of test scenarios becomes visible. A flowchart of conversation inflection points can expose branches you overlooked.

*Nobody defined what happens with off-topic questions.*

Compare your plan with Anthropic's car insurance example, which has four key tasks: greeting and general guidance, product information, conversation management, and quote generation. Conversation management is the one missing here. It covers staying on topic and redirecting off-topic questions to relevant subjects. In the example, Claude says that it does not discuss unrelated topics and brings the user back to car insurance. The same planned interaction opens with a warm greeting, includes source links with answers, and ends with follow-up answers, next steps, and a close.